Say a developer writes a private set of held-out cases, scores a Claude app on them during an eval hill-climb, and plans to quote the result. Leaving the output in a run log and nowhere else is not allowed. The cases and their raw results are treated like every other reported number in `/claude-api hillclimb`, which means saving them into the per-round directories known as the recorded `vN/` layout.